"But I never disabled anything," says the developer of a concert-ticketing assistant. His Claude Sonnet 5.5 request was rejected with a message about thinking being disabled, and a search of the codebase finds no such word. The request sends `"thinking": {"type": "between_tools"}` with `xhigh` effort.

The wording of these Claude API errors is broader than it looks. In the 400 messages for effort that is too high and for effort that cannot change, "thinking is disabled" also covers `"between_tools"`, the value that Claude Sonnet 5.5 takes in place of `"disabled"`. His request counts as thinking off.

The advice to "enable thinking" has a specific meaning too: adaptive thinking. He follows it by removing `thinking` from the request or by sending this value:

```json
{"type": "adaptive"}
```

He could instead keep `"between_tools"` and lower effort to `high` or below.